**Q:** After a skills request to Claude from Go, where do I find out which container it ran in? I'd like my next call to use the same one, and I don't see how to carry it over.

**A:** The Messages API response reports it in `response.Container.ID`. In the Anthropic Go SDK that field is a string, and it is `""` when the response has no container. To reuse it with Agent Skills, wrap the value in `anthropic.String(...)` and assign it to `Container.OfContainers.ID` on the next request, but only after checking that it isn't empty:

```go
if response.Container.ID != "" {
    next.Container.OfContainers.ID = anthropic.String(response.Container.ID)
}
```

`next` is the follow-up `anthropic.MessageNewParams`, already built with `OfContainers: &anthropic.ContainerParams{Skills: skills}` so that the same skills accompany the id.